The Booking.com plugin listing on claude.com includes a warning about trust in plugin developers. It reads: "Only use plugins from developers you trust. Anthropic does not control which tools developers make available and cannot verify that they will work as intended or that they won’t change." The Booking.com plugin itself is for searching, comparing and finding accommodation directly in Claude.